Wanting more human review, an engineering director named Colm had Auto mode switched off for his organization. The result surprised him: on some laptops, Claude Code began running shell commands with no prompt at all.

Those laptops carry a broad allow rule, such as `Bash`, in their managed settings. In Auto mode and in plan mode, Auto mode's check ignores a broad rule like that and checks each command itself. Turning off **Allow Auto mode** in the Enterprise Admin Console, or setting `permissions.disableAutoMode` in the console's JSON, stops this check. The computer's broad allow rule then lets Claude Code run commands without asking signed-in developers.

The console can't remove that rule. To make Claude Code ask again, Colm's administrator adds an ask rule to the console's JSON. Versions before 2.1.337 drop the computer's `permissions.allow` at sign-in.